Two access tokens, two caches: that rule applies to some results from a Model Context Protocol (MCP) server on version 2026-07-28. Such a response MAY still be stored and reused, but only inside the authorization context that obtained it, and a cache holding it MUST NOT be shared with another context. The server marks a result this way, for instance on `ReadResourceResult` or `ListResourceTemplatesResult`, by giving the `cacheScope` field the value `"private"`.